**Q: Our old Claude Code setup script exports `ANTHROPIC_SMALL_FAST_MODEL` for the background stuff. That's still the right variable, isn't it?**

Not anymore. `ANTHROPIC_SMALL_FAST_MODEL` is deprecated in Claude Code, and its replacement is `ANTHROPIC_DEFAULT_HAIKU_MODEL`, so change the script to export that name instead.

The newer variable sets the model used for the `haiku` alias, which selects the fast and efficient Haiku model for simple tasks, or for Claude Code's background functionality. Its value must be a full model name, or the equivalent identifier for your API provider. Claude Code reads environment variables at startup, so run the updated script before launching `claude`, or restart any session that is already open.